**I log every 404 from the Claude Enterprise group membership calls as "user not in company". A teammate says that's wrong. Is it?**

Your teammate is right, because the status means something different for each Admin API operation.

When adding, with `POST /v1/organizations/rbac_groups/{rbac_group_id}/members`, a 404 says the user isn't a member of any of your enterprise's organizations. Your message fits that case.

When removing, with `DELETE /v1/organizations/rbac_groups/{rbac_group_id}/members/{user_id}`, a 404 says the user isn't a member of that particular group. It tells you about the group only, so the person may well still belong to one of your organizations.

Log the two separately, for example "not in any enterprise organization" for adds and "not in this group" for removals.